Will a test round finish over lunch, or does it need the whole night? The developer of a wine shop's Claude-powered pairing assistant tried to answer by guessing how fast each reply usually arrives and multiplying by the number of test dishes.

Planning an eval hill-climb, where the app is changed and a fixed eval is rerun each round, calls for a measured duration instead of an estimate. The developer times a real run end-to-end, from launching the eval to its finish, and scales that result. If one pass over the cases at one rep (a single run of each case) took 14 minutes, that measurement is the basis for the planned reps and rounds. Wall-clock time is one of four inputs to the loop's estimate, beside summed `usage` tokens, provider prices and an allowance for per-round analysis.